# Timeline: two sessions through the `docker-memory/` demo

The `docker-memory/` demo in anthropics/claude-quickstarts (under `managed-agents/self-hosted-sandboxes/`) runs Managed Agents sessions in local containers with a memory store attached. This is the order of events once the resources and the environment key exist.

**Startup.** `./start.sh` builds the image and begins polling for sessions. The line `polling env=env_...` at the end of its output means all is well.

**First session.** A second terminal runs `ant beta:sessions create ... --initial-event ...` as given in the demo's README, with IDs read from `claude-lock.json`. This demo adds `--resource "{type: memory_store, ...}"` to the command.

**Container start.** In the baseline `docker/` demo a container runs `ant beta:worker run` with the environment key. Here it runs `worker.py`, the Python SDK's `EnvironmentWorker`, holding nothing but a per-session token. The memory store is mounted at `/mnt/memory/<slug>` and synced back.

**While the agent works.** The poller is busy with this session alone. The `ant` CLI stops a work item as soon as `on-work.sh`, the script that launches the container, returns, so the script stays attached. Running sessions concurrently takes additional `start.sh` processes.

**Sixty seconds after the agent finishes.** The log shows `session idle after end_turn ...; stopping`, and the container exits.

**Second session.** With the first container gone, create another session that asks the agent what it remembers. Two commands confirm persistence, the first showing the recall in the session's events and the second showing the store on the server side:

```
ant beta:sessions:events list --session-id ...
ant beta:memory-stores:memories list --memory-store-id "$store" --view full
```

The `$store` value comes from `claude-lock.json`, read as the demo's README shows.